Ben, a contractor building a legal-research assistant, wrote his own TypeScript interface to describe what comes back when a helper agent finishes. He assembled it by printing sample outputs, and he isn't sure it covers the real shape.

He doesn't need to maintain it. In version 0.3.207 of the Claude Agent SDK for TypeScript, the Agent tool's structured result got a published SDK type, `AgentToolCompletedOutput`, that matches the emitted object exactly. The Agent tool is the one that runs subagents, the helper agents in Ben's design. After upgrading to 0.3.207 or later, he can delete his interface and annotate his handler with the published type:

```ts
function handleAgentResult(result: AgentToolCompletedOutput) {
  // fields are checked against the SDK's own type
}
```